**How to check a Zoom Contact Center web integration against the Zoom plugin's guardrails**

The `contact-center/web` skill in the partner-built Zoom plugin, part of Anthropic's knowledge-work-plugins repository on GitHub, sets four "Hard Guardrails" for work with the Zoom Contact Center SDK for Web. They can be applied as a review when an integration misbehaves.

1. **Validate CSP and allow-list settings.** The skill requires that CSP (Content Security Policy) and allow-list settings be validated before anyone debugs logic, so this check comes ahead of the code review.
2. **Check how campaign SDK calls are gated.** This rule applies when the integration uses the campaign SDK. The skill's wording is: "For campaign SDK, gate calls behind `zoomCampaignSdk:ready`."
3. **Check how state is persisted.** The skill says to persist state by `engagementId`, the identifier of an engagement.
4. **Account for context changes.** The skill tells developers to expect context switching and background app behavior.

For a short structured pass, the skill has a `RUNBOOK.md` file, which it describes as a "5-minute preflight and debugging checklist."

Some problems belong to a neighboring skill in the same plugin, and `contact-center/web` chains to three of them. Questions about in-client app APIs and auth flows go to the `zoom-apps-sdk` skill. Identity and OAuth are handled by the `oauth` skill. The cobrowse workflow is covered by the `cobrowse-sdk` skill.